A home-made helper method sits at the top of a pottery studio's class-booking bot. It checks several environment variables in turn and passes whichever secret it finds to the Claude client. The developer wonders whether this plumbing is needed before he adds Claude Managed Agents to the bot.

The Anthropic Ruby SDK already resolves credentials from the environment. Built with no arguments, the client accepts any of three sources:

- the `ANTHROPIC_API_KEY` environment variable
- the `ANTHROPIC_AUTH_TOKEN` environment variable
- a profile created by running `ant auth login` with the `ant` CLI

The helper can be replaced with two lines:

```ruby
require "anthropic"
client = Anthropic::Client.new
```

This form is the preferred one for local development. One caution applies to the third source: through at least gem version 2.22.0, the client never renews an `ant auth login` sign-in.